**Who is working without a department tag?**

An administrator at an eligible Claude Enterprise organization wants to learn who is behind the usage that no department covers. Two edits to the beta Usage and Cost Analytics API cost request by tag answer that. First, remove the tag grouping and group by `actor`. Second, restrict the results with an empty-valued filter on `claude_apps`, which for the key `cost_code` takes the URL form `tags[claude_apps][cost_code][]=`.